**Keeping the one-click Slack setup in step with its manifest**

Editing `slack/manifest.yaml` in the Daily brief quickstart (anthropics/claude-quickstarts) calls for a follow-up change, because README.md carries a URL-encoded copy of that manifest inside a link starting with `https://api.slack.com/apps?new_app=1&manifest_yaml=`. The maintainer runs the one-liner stored in the HTML comment just above it, then pastes the output in as the new target of the "Create the Slack app" link.